**Q: I only use the synchronous client, so I assume the raw response changes in `anthropic` v1 for Python don't touch me. I just read `response.text` and `response.content`. Right?**

They do affect you. In v1 of the Anthropic Python SDK, those two attributes on the object returned by `.with_raw_response` became methods, and this applies to the sync client as well as the async one. `response.text` is now `response.text()`. `response.content` also changed its name and is now `response.read()`.

```python
# 0.x
body = response.text
raw = response.content

# v1, sync client
body = response.text()
raw = response.read()

# v1, async client
body = await response.text()
raw = await response.read()
```

The only part specific to the async client is the `await` in front of each call.